**Adjusting a slash command for Windows and Unix-like systems**

After a Claude Code slash command has detected its platform and saved the result in a variable, it can branch to pick values that suit that system. The test `[ "$PLATFORM" = "Windows" ]` selects one set of assignments, and the `else` branch selects the other:

```bash
# Windows-specific handling
PATH_SEP="\\"
NULL_DEVICE="NUL"

# Unix-like handling
PATH_SEP="/"
NULL_DEVICE="/dev/null"
```

The path separator and the null device therefore differ by platform. These assignments come from the "Platform-Aware Command" sample in the marketplace-considerations reference of the command-development skill, in the plugin-dev plugin of anthropics/claude-plugins-official.